**Gating every write in the build-connector skill**

The build-connector skill of Anthropic's Small Business plugin tells Claude to gate every write, and the gate has to state what will change before asking the owner to confirm. Its example concerns a work order:

```
This would mark WO-4471 complete and set the close date to today.
Confirm?
```

The skill says the rule holds regardless of what the owner requested, and adds: "It is not a preference."